The Code with Claude session description for Sumeet Doshi of HaemoLink opened with a statement of the problem: "Every minute a doctor can't find blood a life is at risk." It then said that Doshi would share how he went from seeing this crisis to shipping HaemoLink, a mobile app that the description said was in active pilot with doctors.